**Managing a federation rule that grants admin scope**

A federation rule that itself grants the `org:admin` scope has to be managed in the Claude Console. The Anthropic Terraform provider has an `anthropic_federation_rule` resource and manages federation rules on the Claude API with an `org:admin` token, but such a token isn't sufficient for a rule of this kind. It's one of the organization changes that require the Console regardless of whether Terraform's credential has `org:admin`.